A bootcamp student wants Claude to search among her project's tools by pattern. She copied a web search definition as a template, leaving in `max_uses` and giving the entry a name of her own, `finder`.

What she needs is the regex tool search tool in the Claude Messages API, and it has a fixed shape. Its `type` is either `tool_search_tool_regex_20251119` or `tool_search_tool_regex`. Its `name` must be `tool_search_tool_regex`, which is the name the model calls it by and the one shown in `tool_use` blocks. She replaces her entry in `tools` with this:

```json
{
  "type": "tool_search_tool_regex",
  "name": "tool_search_tool_regex"
}
```

The optional fields are `allowed_callers`, `cache_control`, `defer_loading` and `strict`. `max_uses` is not among them, so she removes it. A separate BM25 variant exists under the name `tool_search_tool_bm25`.